**Reading the ID and status of a newly registered customer bucket**

An ID and a status come back when you register a customer's bucket for Enterprise Frontier Safeguards (EFS) on Claude Platform. In Python, read them as `storage.id` and `storage.status.type`. This Amazon S3 example sets the customer's user profile ID, which is accepted only at registration:

```python
client = anthropic.Anthropic()

storage = client.beta.organization.external_storage.create(
    display_name="Example Co retention",
    user_profile_id="uprof_011CZkZCu8hGbp5mYRQgUmz9",
    provider_config={
        "type": "aws",
        "account_id": "444455556666",
        "bucket_name": "exampleco-claude-retention",
        "region": "us-east-1",
    },
)

print(storage.id, storage.status.type)
```

A Google Cloud Storage bucket needs a `gcp` `provider_config` in place of the `aws` one (`ProviderConfig` in C# and Go, `providerConfig` in Java and PHP). The Admin API method is `client.beta.organization.external_storage.create`.